An organization that uses customer-managed encryption keys (CMEK) with Claude Enterprise loses access to one analysis feature, and the same is true for one that has a HIPAA configuration or a hybrid deployment with inference running on its own cloud provider. The unavailable feature is smart reports, the reports on a team's Claude usage, cost and friction. The Enterprise plan alone does not make them usable in these setups.